**One server for older and newer MCP clients**

Ingrid operates a school-timetable server on the Model Context Protocol (MCP). Some staff use an older client that opens each connection with a greeting step, and others use a newer one that sends requests straight away. She is considering running two copies of the server.

The MCP specification, revision `2026-07-28`, lets one server cover both groups. Legacy clients (`2025-11-25` and earlier) expect an `initialize` handshake. Modern clients (`2026-07-28` and later) put version, identity and capabilities in per-request metadata. A server that wishes to support both MAY implement both behaviors, which makes it a dual-era implementation.

Ingrid keeps her `initialize` handling for legacy clients and adds handling of per-request `_meta`, along with `server/discover`, which `2026-07-28` servers MUST implement. Supporting both eras is optional, and a server may support only modern versions.